An agent update in Claude Managed Agents (beta) changes permission policies only for sessions created after the update. Sessions that are already running keep the toolset configuration they were created with, including its policies. To change the permission policies of an existing session, update that session's tools, since changing the agent does not reach it.